A data retention exemption is the prerequisite for organizations that use Claude through Amazon Bedrock and want verified access for advanced security work. The exemption counts only if it covers the program itself. Where that condition is met, Defense, Red Team, and Specialized Access are all available on Bedrock under Anthropic's Cyber Verification Program (CVP).